To stop URLs found in a particular tool's results from becoming fetchable, a Terraform configuration for a Claude Managed Agents agent names that tool in an exclusion list. Between 1 and 128 tools can be named, with no name repeated. Leaving the exclusion list empty does not work, because it is rejected; excluding nothing is expressed with `all`. In the `anthropic_beta_agent` resource of the Anthropic Terraform provider, this list is `tools.agent_toolset_20260401.configs.web_fetch.url_sources.server_tool_results.except.tools`.

```terraform
# exclude search results
server_tool_results = { except = { tools = [{ name = "web_search" }] } }

# exclude nothing
server_tool_results = { all = {} }
```